A top-N list of connectors needs no explicit direction: when `order_by` names a metric, results default to descending, whereas the endpoint's sort column, `connector_name`, defaults to ascending. Passing `asc` or `desc` overrides this for the `order_by` field or, if that is omitted, for the default field (a 400 when combined with `group_by[]` or a `product`, `rbac_group_id` or `user_id` filter). The parameter is `order` on the Claude API's beta Get Connector Usage endpoint, for Claude Enterprise organizations with a `read:analytics` key. This call returns the top ten connectors by distinct users:

```
GET /v1/organizations/analytics/connectors?date=2026-03-02&order_by=distinct_user_count&limit=10
```